A 576-line rulebook named PORTING.md plus a one-sentence kickoff: that was the actual "prompt" for Bun's 1M+ line port from Zig to Rust, according to the README of the Claude Code Migration Kit. The Bun port is one of the real production migrations against which the kit's prompts were generalized and reviewed. Readers should therefore treat those prompts as reconstructions rather than records of what was typed in real sessions.